Your build tool needs several minutes, and you would like Claude Sonnet 5.5 to handle the user's next message in the meantime. On the Messages API, this takes two changes. First, add the wait tool to the request's `tools`, which gives the model something to call once it has no other work. Second, reply to the build call at once with a `tool_result` block that carries `status: "running"`, and send the real outcome in a later `tool_result` block. This pattern is the feature called async tools. Confirm that your model supports it on your platform, since only select models do.